**Q: We set up an MCP tunnel in claude.ai a while back, and nobody remembers whether it was the early preview kind. Can I tell by looking?**

**A:** Yes. Open the tunnel's page in claude.ai and check for the three marks of a research preview tunnel:

1. The page carries a **Beta** badge.
2. The page shows **Beta token**.
3. The page lacks a **Connect tokens** section.

One of these is enough, so you don't need to find all three. The third is easy to overlook, because it is something missing from the page.

If any of them applies, read the "Upgrading from research preview" guidance first, before you start working with a Claude Enterprise MCP tunnel release such as 3.0.0.